A finance director has noticed that a revenue question asked twice can come back with two different numbers, and she wants a way to ask such questions in Claude and get answers she can check. WisdomAI, a plugin listed in the Claude marketplace, is aimed at this problem. Its tagline is "Trustworthy answers from your governed enterprise data." The listing describes WisdomAI as the enterprise data harness inside Claude, meant for complex analytical questions where the answer has to be deterministic, traceable and consistent. Those three qualities are the listing's own description of the questions the product targets. To bring it in, the director would use the "Add to Claude" link on the WisdomAI marketplace page.